Which teams has the grants officer given her homemade proposal plugin to? A developer at an environmental nonprofit wants that answer on an internal page, with the latest handoffs on top and individual colleagues left out.

For Claude Enterprise organizations, the Plugins API answers it in one read:

```
GET /v1/organizations/plugins/{plugin_id}/shares
```

The endpoint lists who the owner of a member-owned plugin has shared it with. Results are ordered by `granted_at` descending, which already puts the newest first. Each entry points at one of three kinds of recipient: every member (`organization`), a group (`rbac_group`), or a named member (`organization_member`). Filtering by `target_type` with the value `rbac_group` keeps only the teams.

The request needs an Enterprise Admin API key with the `read:plugins` scope. Shares are read-only through this API, and a listed one gives access only while that kind of sharing is on in claude.ai.